The `/written-consent` skill in the corporate-legal plugin of Anthropic's claude-for-legal repository tells non-lawyer users how to find an attorney, solicitor, barrister or other authorised legal professional. It directs them to contact their professional regulator for a referral service. The bodies it names are the state bar in the US, the SRA or Bar Standards Board in England & Wales, and the Law Society in Scotland, Northern Ireland, Ireland, Canada or Australia. Users elsewhere are pointed to their jurisdiction's equivalent.